When a developer wants to retrieve a Vercel deployment's logs and have them analyzed without leaving Claude Code, the Vercel plugin offers a dedicated slash command for it:

```
/vercel-logs
```

Fetching and analysis both come from that one command. The plain-language request "check my deployment logs" can also trigger the plugin's log capability.